Halfway through reading a brief, an advisor spots a citation beside a fund's value and types, "Can you show me the page that came from?" The `/alts-brief` skill in Anthropic's Claude for Financial Advisors plugin gives Claude a set procedure for a citation that a read returned. Claude lists this directory:

```
${CLAUDE_PLUGIN_ROOT}/providers/
```

If it holds a folder named for the platform behind the citation, Claude reads every file in that folder and follows what the files say about showing a cited source. The skill treats this as the advisor's request and not as a data read, so it adds nothing to the brief. With no such folder, or nothing in it about showing a source, Claude says it can't open the source from there and gives the citation and the link as the brief carries them.